A QA lead debugging an agent wants to see each request it sends and apply rules finer than a list of permitted sites.

The Anthropic Sandbox Runtime (srt) README describes an advanced option, "Bring Your Own Proxy", in which the sandbox uses your own proxy instead of the built-in ones. It enables traffic inspection, using tools like mitmproxy to inspect and modify traffic. It also enables custom filtering logic beyond simple domain allowlists, and audit logging of all network requests for compliance or debugging. The README's example starts mitmproxy with a custom filtering script:

```bash
mitmproxy -s custom_filter.py --listen-port 8888
```

One caveat affects her plans. The README notes that custom proxy configuration is not yet supported in the new configuration format, and that the feature will be added in a future release.